**If I download Claude batch results instantly, is anything really stored?**

*My poller grabs results within seconds of a batch ending. I figured that makes batches effectively storage-free, so why is the feature marked ineligible for zero data retention?*

Fast retrieval doesn't remove the need for storage. The Message Batches API works asynchronously: you submit Messages requests, they are processed independently, and you collect the results later. That design requires both inputs and outputs to be held server-side until the batch has completed and its results have been retrieved. Processing can take up to 24 hours, although most batches finish in less than 1 hour.

Batch data is also retained for up to 29 days after batch creation. The required asynchronous storage and that 29-day retention are together why batch processing is not eligible for zero data retention (ZDR).